An IT manager at a manufacturing firm supports two hundred developers who each connect their coding assistant to outside tool servers. To keep support manageable, she wants one company-wide list of approved servers and another of blocked ones. One team also says that its server type did not work on the native install.

In Anthropic's Claude Code these are MCP servers, and two releases answer her. Version 2.0.22 added support for an enterprise managed MCP allowlist and denylist. The allowlist fits her approved servers and the denylist her blocked ones, and both are managed by the enterprise.

The team's complaint concerns SSE MCP servers, which were enabled on the native build in Claude Code 2.0.30. Developers running a native build older than that need to update before using such a server.